Priya maintains a project whose `.envrc` file gets edited, deleted and recreated by several tools. Her reload script breaks whenever the file has just been removed, because it can't tell an edit from a deletion.

Claude Code's FileChanged hook, which runs when a watched file changes on disk, gives her that information. Besides the common input fields such as `session_id` and `cwd`, the hook's JSON input has two more. `file_path` is the absolute path of the affected file. `event` is `"change"` when the file was modified, `"add"` when it was created, and `"unlink"` when it was deleted. A command hook reads this JSON on stdin:

```json
{
  "hook_event_name": "FileChanged",
  "file_path": "/Users/my-project/.envrc",
  "event": "change"
}
```

Priya's script can check `event` first and skip the reload when the value is `"unlink"`.